A Sonnet model can guide an Opus 4.8 or Opus 4.7 executor, but only Claude Sonnet 5.6 or Sonnet 5.5; Sonnet 5 is refused, and so are Haiku 5.5 and Opus 4.6. The other valid advisors for these two executors (the models running the task) are `claude-opus-4-8`, `claude-opus-4-7`, Opus 5, Opus 5.5, Opus 5.6, and Mythos and Fable at 5, 5.1 and 5.2. The pairing is enforced by the advisor tool, a beta Claude Messages API feature, which answers a refused pair with `400 invalid_request_error`.